**One teammate's helpers can't delegate**

Two engineers run the same migration workflow in Claude Code, in which a subagent (a helper spawned from the main conversation) splits its job among further subagents. It works for Mei. For Jonas, the first subagent can't start any helpers of its own. The difference is the version: Jonas is on v2.1.218.

The nesting limit comes from `CLAUDE_CODE_MAX_SUBAGENT_SPAWN_DEPTH`, the number of subagent layers allowed below the main conversation. In Claude Code v2.1.217 through v2.1.218, its default was 1, so a subagent couldn't spawn its own unless the limit was raised. Version 2.1.219 raised the default to 3.

Jonas can move to v2.1.219 or later, or stay on his version and raise the limit himself with a positive whole number in plain digits:

```bash
export CLAUDE_CODE_MAX_SUBAGENT_SPAWN_DEPTH="3"
claude
```